# Skills, plugins, and managed projects in Claude Desktop v20.10192.0 (3P): a short lesson

Reusable material reaches users of a third-party (3P) Claude Desktop deployment from two directions: the administrator hands it out, or users create and add it. Version 20.10192.0 (2026-12-29) touched both.

From the administrator's side came `managedProjects`, ready-made projects that contain instructions for Claude. Each user worked in a copy. An edit by the user detached that copy from updates, because the administrator's later changes arrived only in copies that users had left unchanged.

From the user's side, Claude began offering to turn steps that a person often repeats into a skill. The offer did not appear where `skillCreationEnabled` was `false`. Plugin suggestions changed as well: Claude's reply paused for up to ten minutes, waiting for the user to press Add or Not now, and it could then use the skills of a plugin that the user added.

Two controls around this material also changed. Security scans, governed by `skillScanningEnabled`, were extended to plugins that people upload. A skill with compiled Python or Node libraries could now be saved, and it carried a caution. Most Office files and databases no longer triggered one.

The other control was a pair of lists edited in Setup and the admin console, `allowedPluginMcpServers` and `allowedWorkspaceFolders`. Deleting the final entry from either list now meant that it allowed nothing. An administrator who wanted to allow everything had to pick Not set.